The Default Workspace of a Claude Platform organization is a weak home for custom Agent Skills that need isolation. Adding people or services to other workspaces does not remove them from it: all service accounts, plus all users whose organization role allows API access, can use it alongside the workspaces they were added to. Since any API key with access to a workspace can read, use and delete the custom Skills there, Skills that must stay separate go in their own workspace, reached only with keys scoped to it.